Giving a customer support agent CRM integration skills and a financial analysis agent risk assessment skills is one way to specialize the members of a multi-agent system. The same mechanism serves a lone agent by adding to its baseline capabilities. Because each capability is a separate package, a team can revise it with no rewrite of the agent's logic and can let several agents share it. Anthropic describes this implementation approach for Agent Skills in "Building effective AI agents."